`str_replace` can act as a deletion in the Claude API memory tool, the client-side tool through which Claude edits files under `/memories`. The command normally swaps `old_str` for `new_str`, but `new_str` may be left out:

```json
{
  "command": "str_replace",
  "path": "/memories/preferences.txt",
  "old_str": "Favorite color: blue"
}
```

For this input, your application removes `Favorite color: blue` from the file and writes nothing in its place. A handler, the code that executes memory commands, must therefore accept calls in which the field is absent.